Three branches are enough to handle every cache diagnostics outcome on the Claude API: no result object, an object whose reason is empty, and an object with a reason attached. The Python code below covers them for a response `r2` returned by the Anthropic Python SDK.

```python
diagnostics = r2.diagnostics
if diagnostics is None:
    print("No divergence detected.")
elif diagnostics.cache_miss_reason is None:
    print("Comparison still pending.")
else:
    print(f"cache_miss_reason: {diagnostics.cache_miss_reason.type}")
```

In JSON terms, those branches match the possible values of the `diagnostics` field on the response `Message`: `null`, `{"cache_miss_reason": null}` and `{"cache_miss_reason": {...}}`.